**Q: I reworded a first-party plugin's description in its `plugin.json`. I assume the claude-for-legal marketplace listing needs no edit from me?**

It does need one. For first-party plugins in anthropics/claude-for-legal, the description appears in two files: the marketplace manifest `.claude-plugin/marketplace.json` and the plugin's own `.claude-plugin/plugin.json`. The repository's CLAUDE.md says three fields, `name`, `description` and `author`, should match between those files field for field. It tells contributors that a description changed in one place must be changed in the other. So copy your new wording into the plugin's entry in `marketplace.json`, and do the reverse if you ever edit the marketplace entry first.